**Q: I've mostly seen hooks read these `.local.md` settings files. Can one of my plugin's commands adjust what it does from the same file?**

It can. The plugin-settings skill in Anthropic's plugin-dev toolkit shows a Claude Code plugin command that customizes its behavior from settings. The example declares the Read and Bash tools in `allowed-tools`, and its steps check that the file exists, read it with the Read tool, parse the YAML frontmatter and apply the settings to the processing:

```markdown
---
description: Process data with plugin
allowed-tools: ["Read", "Bash"]
---

# Process Command

Steps:
1. Check if settings exist at `.claude/my-plugin.local.md`
2. Read configuration using Read tool
3. Parse YAML frontmatter to extract settings
4. Apply settings to processing logic
5. Execute with configured behavior
```